**Q: I came across something called idea-generation in one of Anthropic's finance repos. What is it for?**

It is a skill, meaning a file of written instructions for Claude, inside the market-researcher agent plugin of Anthropic's GitHub repository anthropics/financial-services. Its job is systematic stock screening and investment idea sourcing. The skill combines three approaches: quantitative screens, thematic research and pattern recognition. Together they are meant to surface new ideas in both directions, long ideas (buying a stock) and short ideas (betting against one). The file lives at `plugins/agent-plugins/market-researcher/skills/idea-generation/SKILL.md`. The repository states that its agents draft analyst work product for review by a qualified professional and do not make investment recommendations.